**Drawing the sign-in path for a system diagram**

Priya, a platform engineer at a logistics company, is updating an internal diagram of connected tools. She needs to label which component holds a user's credentials when Claude reads that person's Outlook mail, and she has penciled in the integration's server.

That label is wrong for Claude's Microsoft 365 connector with work or school accounts. Credentials are encrypted and managed by Anthropic's backend infrastructure. The connector's MCP (Model Context Protocol) server itself neither stores nor manages them. To reach Microsoft's Graph API, Microsoft's Azure SDK handles the On-Behalf-Of token exchange and token caching, on a per-user basis. Priya's diagram should therefore place encrypted credentials in Anthropic's backend, mark the MCP server as holding none, and show the Azure SDK exchanging and caching tokens for each user separately.